Interleaved thinking belongs in any budget for a Claude task with many tool calls. The feature lets supported models, Claude Opus 5.6 among them, think after tool results, so both output limits and cost estimates have to allow for it. Each round of thinking is billed as output, then as input for the rest of the turn. The Messages API parameter `max_tokens` applies per request and does not bound the whole loop, while a task budget gives Claude a target for the turn.